**What can Claude actually do on mobile besides chat?**

Anthropic's November 20, 2025 article on the Claude apps names three things Claude can do on mobile: draft messages, create calendar invites and make plans using your location. These were presented as part of Claude meeting people where they are already working, on the reasoning that a thinking partner isn't useful if it is stuck in one place. The same article lists mobile alongside the browser, through Claude in Chrome, and connected tools as the places where Claude can help.